To extend the list of values that a project tag key holds, an eligible Claude Enterprise organization sends a `POST` request whose path names the key. The key's ID, which begins with `tkey_`, fills the `project_tag_key_id` slot in this path:

```
/v1/organizations/apps/project_tag_keys/{project_tag_key_id}/values
```

This operation is called Add Project Tag Value. It is part of the Claude Admin API's project tags support, which is a beta feature.